Overlapping text, cut-off text and leftover placeholders are the problems Claude is instructed to look for once a one-page company profile slide has been created. It first turns the slide into an image, then inspects the text and confirms that all data is populated, and finally presents the preview so the user can approve it. These four actions form the visual review step of the `/one-pager` command in the Investment Banking plugin, published in Anthropic's anthropics/financial-services repository.